Matter workspaces in Anthropic's litigation-legal plugin, which keep each client or engagement's context apart, are off by default. In-house users run at practice level only and never see them. There are two ways for the feature to turn on: at cold-start, the plugin's initial setup interview, for private-practice users, or through an edit to `## Matter workspaces` in the practice-level CLAUDE.md file.